**Keeping work alive when you switch sessions**

Sending a Claude Code session to the background with `←`, which opens the research-preview agent view, can interrupt work in progress. Forcing the move with a second `←` while foreground subagents are active makes them start over from the beginning. A shell command Claude has running in the foreground is stopped by the move and might be rerun afterward. To preserve that command, convert it into a background command during the period when Claude Code is still waiting, using `Ctrl+B`.